**Finished session, missing sandbox object**

A few minutes after a self-hosted Claude Managed Agents session ends on Kubernetes, searching for its sandbox by session ID turns up nothing. The cause is cleanup by the dispatcher, which starts sandboxes on Kubernetes and has by then deleted this one. Look at the pods and their nodes instead:

```bash
kubectl -n cma get pods -l anthropic.com/role=sandbox -o wide
```

From there, follow the `Terminating`-pod procedure. Force-stopping the work item and replacing credentials are part of it, so you don't repeat them from the regular procedure.